**Q: I want Claude to look at our repos, issues and PRs but never change anything. Do I need to lock each write tool individually?**

Not with the local GitHub connector in Claude Desktop on third-party inference. Setting `readOnly` to `true` starts the bundled github-mcp-server with read tools only, and write tools aren't registered at all. To narrow it further, list the toolsets (groups of tools) to enable in `toolsets`, separated by commas. Left unset, it defaults to the bundled server's default toolsets.

```json
{
  "name": "GitHub",
  "server": "github",
  "clientId": "OAUTH_APP_CLIENT_ID",
  "toolsets": "context,repos,issues,pull_requests",
  "readOnly": true
}
```

For control over a single tool, `toolPolicy` sets per-tool approval locks, the same as for any server in `managedMcpServers`.